A Java `enum` is a closed type, and it is not trivially forward compatible. For that reason the Anthropic Java SDK does not use plain enums. If it did, an update to the Claude API that introduced a new enum value in a response could cause runtime exceptions. The SDK uses open enum-like classes instead, `Model` and `AnthropicBeta` among them, and these can be constructed from any string with `of(String)`.